**Questions and answers: spreadsheets in the Statement Auditor plugin**

*What is Statement Auditor?*
It is a plugin that audits pre-generated LP (limited partner) statements before distribution, and it is listed in the Claude marketplace on claude.com. Two of its components, audit-xls and xlsx-author, deal with spreadsheets.

*What does audit-xls look for?*
The component examines a spreadsheet for formula accuracy, for errors and for common mistakes.

*Must audit-xls review a whole workbook?*
No. The listing gives three scopes. The narrowest is a selected range, the next is a single sheet, and the widest is the entire model.

*Does it check anything specific to financial models?*
Yes. Its description includes financial-model integrity checks, and BS balance (balance sheet balance) is a named example.

*What does xlsx-author do?*
It produces a .xlsx file on disk. The listing calls this mode headless and contrasts it with driving a live Excel workbook.

*When is xlsx-author the intended tool?*
It is intended for managed-agent sessions in which no Office app is open.

*How do the two components differ?*
One reviews a spreadsheet and the other produces one. Someone who suspects a faulty formula on one sheet would scope audit-xls to that sheet, or to a selected range within it. A managed-agent session that has to deliver a spreadsheet with no Office app open would use xlsx-author to write the .xlsx file to disk.